Getting a new client set up takes Amara, a customer success lead, several separate jobs, and she wants one Claude skill to cover the whole sequence. Her draft summary says only that it helps with new clients, which hides what the skill delivers.

Anthropic's "The Complete Guide to Building Skills for Claude" has a sample for this case, marked as a good description with a "clear value proposition." The `description` is the frontmatter field in `SKILL.md` that tells Claude what a skill does and when to use it:

```yaml
description: End-to-end customer onboarding workflow for PayFlow. Handles account creation, payment setup, and subscription management. Use when user says "onboard new customer", "set up subscription", or "create PayFlow account".
```

The sample calls itself an end-to-end onboarding workflow, names the three things it handles, and finishes with trigger phrases such as "onboard new customer" and "set up subscription".